Leaf-first ordering, libraries before apps, does not fit every change in a same-stack version upgrade. A move from `javax` to `jakarta` or to a new ORM major version affects all consumers, so it is planned as one coordinated cut in a cross-cutting phase. A shared node that the preflight boundary check shows is used from outside the scope may not be quietly migrated in place; its phase must choose between serving old and new consumers through multi-targeting or publishing both, bringing those consumers into scope, and scheduling the break. Both rules are uplift overrides in the `modernize-brief` command of the code-modernization plugin.